**Is there something in Claude that keeps an eye on our repos for security holes, or do I have to paste code into a chat every time?**

Claude Security is built for that job. It is a capability built into Claude that watches your codebases for security vulnerabilities continuously. When it reports a problem (called a finding), it tracks that finding until the issue is fixed, and it suggests targeted patches. Those patches are proposals for a person to review, so your engineers stay in the loop. The aim is to help teams find and fix issues that traditional methods often miss. Check your plan first: Claude Security is in beta and is available to users on Enterprise plans.